Re-authorizing with only the newly challenged scopes can cost an MCP client permissions that it needs for other operations. The 2026-07-28 Model Context Protocol specification, which defines authorization for HTTP-based transports, addresses this with a SHOULD: include the scopes from the server's `WWW-Authenticate` challenge alongside any previously granted scopes in the new authorization request. This re-authorization after a scope challenge is called the step-up authorization flow.